An architecture diagram for a campground-reservation bot shows a box labeled "storage object from Anthropic's API" with arrows of data flowing into it. A teammate asks whether that box is where the files physically are, and nobody is sure.

The diagram needs two boxes. In Enterprise Frontier Safeguards (beta), customer-owned storage keeps a workspace's Sealed Safety Data in a bucket in your own cloud account, here Amazon S3. That bucket is the first box. The second is the External Storage, the Admin API's name for Anthropic's record of the bucket. The record is not the bucket itself.

Through the Admin API, the team can do three things with its Amazon S3 bucket: register it, check it, and attach it. The setup file still has to come from the Claude Console.